Background noise behind the speech in a recording can be removed with a plugin from the Claude marketplace, provided that the recording is an audio or video file in the user's MegaScenes library. The plugin takes the file from MegaScenes, cleans the speech, and stores the resulting copy in that library again, so the library is both where the file comes from and where the cleaned version ends up. The plugin that the marketplace lists for this job is called Voice Cleaner.